**Q: Our MCP tunnel's page in claude.ai says "This is a beta tunnel." I was going to bump the chart to version 3 in Argo CD. Any catch?**

Don't do that. In Claude Enterprise, this banner marks a tunnel running Helm chart 2 (or earlier) or the research preview's Docker Compose file, and such a tunnel can't be upgraded in place. You have to replace it with a new tunnel and keep the old one working until the replacement is done.

Never change the old install's chart. With Argo CD or applied `helm template` output, nothing stops chart 3 from replacing that install. Set up the new tunnel next to the old one under the name `mcp-tunnel-3`, with its files in their own directory.